While adding Claude-written listing descriptions to a real estate portal, a C# developer sees the editor offer two request classes with an identical name. She picks one at random and cannot tell whether it belongs with the call she wrote.

The duplication is a known pitfall in the Anthropic C# SDK for the Claude API. `MessageCreateParams`, the type that describes a message request, is defined in both `Anthropic.Models.Messages` and `Anthropic.Models.Beta.Messages`. The client path decides which one is correct:

| Call path | Request type |
|---|---|
| `client.Messages.*` | `Anthropic.Models.Messages.MessageCreateParams` |
| `client.Beta.Messages.*` | `Anthropic.Models.Beta.Messages.MessageCreateParams` |

Her description generator calls `client.Messages.*`, so the non-beta class is the match. `Speed` is another name that both namespaces define, one as the non-beta type and one as its beta-endpoint equivalent.